**The product owner explicitly asked for a grader agent on our FAQ bot. Build it or push back?**

*It's on Claude Managed Agents and answers one customer question per turn.*

Build it, and state what it adds to the cost of every answer. The default differs: in Claude Managed Agents (beta), an agent that handles questions one at a time, such as document Q&A, a tutoring solver or a support agent, works out each answer itself. It gets no roster (list of subagents) of extra solvers, checkers, voters or auditors that redo or grade the same answer, however strongly the brief stresses accuracy, because each extra pass multiplies the per-answer cost. An explicit request for a checker is the exception, and a general wish for correct answers is not such a request.